**`fast_mode` in the Claude Security GitHub Action**

`fast_mode` is an input of the Claude Security GitHub Action that defaults to `false`. Setting it to `true` turns on fast mode: the same model, faster, at about twice the price per token. The provider, the model (such as Fable 5.2 on the Claude API) and your organization's admin must allow it; otherwise the log warns and the scan runs at standard speed. Behind a model gateway, or on a model that has lost fast mode, it can fail the scan.

```yaml
        with:
          fast_mode: true
```